**My tunnel's page in claude.ai has no "Connect tokens" section, but there's no Beta badge that I can see either. Is it a research preview tunnel?**

Yes, it fits the description. An MCP tunnel in claude.ai is a research preview tunnel if its page shows any one of three signs: a **Beta** badge, **Beta token**, or the absence of a **Connect tokens** section. All three don't have to be present, so the missing section is enough.

Such a tunnel has its own procedure, called "Upgrading from research preview". Read that first, before you work through the Claude Enterprise tunnel stack configuration, such as the `mcp-proxy` settings or the Helm chart values.